Nothing runs after a bare session create call in Claude Managed Agents: the agent loop has not started, and the sandbox is not provisioned until the session first has a use for it. This is the result whenever the request includes no events to process. Leaving out the `initial_events` field produces it, and so does sending `initial_events` as an empty list, since the two are equivalent. The status reported for such a session is `idle`.